An SDK maintainer keeps several skill folders for Claude in his project, each with a `SKILL.md` file, but the project was never set up as a plugin and has no `.claude-plugin/plugin.json` manifest. He wonders how a Claude Code listing could describe them without that file.

The README of anthropics/claude-plugins-official calls this case a skill-bundle plugin. When a plugin's source repository ships skills without the manifest, the marketplace entry can declare the skills directly. Two settings in the entry do it: `strict` is set to `false`, and an explicit `skills` array lists the skill directories.

```json
"strict": false,
"skills": [
  "./skill-a",
  "./skill-b",
  "./skill-c"
]
```

The declaration lives in the marketplace entry, so his project can stay without a manifest. For the underlying schema, the README points to "Strict mode" in the marketplace documentation.